A community-forum moderation tool built on Claude has sixty user posts chosen as test cases. The moderator who must approve them asks for something she can open in a browser, and some posts contain pasted markup.

The `/claude-api build-eval` workflow includes a report builder for this. An eval there is a set of inputs, a runner and a grader, and the runner emits rows in `results.jsonl`. If the posts are already in that row shape, the developer runs the report builder on them and hands the moderator the resulting `report.html`.

The builder escapes, sanitizes and sandboxes case text, which matters because text from outside users is untrusted and could carry a `<script>`. It is the workflow's one HTML surface for such content. If the developer doesn't route the posts through it, the alternative is a markdown review file, not a hand-written page.